`workspace_id` on a Workload Identity Federation rule in Claude Platform names the workspace (`wrkspc_...`) whose quota, billing and rate limits apply to the tokens minted under that rule. The workspace has to belong to the same organization, and the rule's target service account has to be a member of it. The field is required when creating a rule, unless the boolean `applies_to_all_workspaces` is `true`, which enables the rule in every workspace of the organization.